A code-review vendor reaches Claude through three clouds and wants enterprise clients to apply to Anthropic so that their source code isn't stored. An engineer proposes connecting a scratch AWS account as a trial and disconnecting it later.

That trial can't be undone alone. Offering end customers zero data retention (ZDR) by application requires links between the cloud side and Anthropic, and the method varies by platform. On Claude Models on Google Cloud (Google managed), the vendor needs linked Google Cloud projects, and on Amazon Bedrock it needs linked AWS accounts. In both cases the vendor can't unlink them itself, so the scratch account would stay linked beyond the engineer's control.

Microsoft Foundry works differently: the vendor asks its account team to link its Foundry organization. User profiles and enrollment links for end customers are still created from an organization on the Claude API.